A second-year PhD student in a microbiology lab has followed her thesis plan step by step, yet each result sends the work somewhere she did not expect. She wonders whether there is a method for changing course without losing momentum at the bench.

Anthropic's bio-research plugin, in the GitHub repository anthropics/knowledge-work-plugins, covers this in its scientific-problem-selection skill. Skill 5 there is Decision Tree Navigation, nicknamed "The Altitude Dance." It teaches researchers to move fluidly between two modes of work. Level 1 is execution, or getting things done. Level 2 is strategic evaluation, or critical thinking about the project.

The reasoning is that projects rarely unfold linearly and require frequent course correction. For the student, surprises are therefore normal, and the skill to practice is moving between her experiments and an evaluation of where they should lead.